An office lease has been amended twice since it was signed, and a paralegal has all three PDFs on his desk. The attorney he supports wants a summary by Friday and will ask, for each item, which clause it came from. He wonders whether a tool for Claude covers amendments as well as the original lease.

The `lease-abstraction` component of the CREparser Lease Abstraction plugin, listed in the Claude marketplace, is described as covering both. Its listing says that it uses CREparser to abstract and review commercial real estate lease PDFs "(and amendments)." Abstracting here means condensing the documents into key terms, rent schedules, critical dates and risk flags. The description adds "with every term cited to its highlighted clause," which addresses the attorney's question: by the listing's account, each summarized term points back to the clause that it came from.